ruff is the tool that the anthropic-sdk-python repository, home of the Anthropic SDK for Python, uses to lint and format its code. The repository's CONTRIBUTING.md gives contributors two scripts for this work. The first one lints:

```sh
$ ./scripts/lint
```

The second formats the code and fixes all ruff issues automatically:

```sh
$ ./scripts/format
```